**The `#[tool]` attribute and a tool's signature (Rust, `rmcp`)**

The `#[tool]` attribute in a Rust Model Context Protocol (MCP) server carries the tool's `description` and its `output_schema`, the schema that the tool's structured content matches. The method under it receives input through `Parameters<...>`, wrapping a request struct, and returns `Result<CallToolResult, ErrorData>`. Both tools in the MCP Rust weather server tutorial (revision 2026-07-28) follow this shape. Here `Forecast` is the server's own output struct, which derives `JsonSchema`, and `MCPForecastRequest` is its input struct:

```rust
#[tool(
    description = "Get weather forecast for a location.",
    output_schema = schema_for_output::<Forecast>()
)]
async fn get_forecast(
    &self,
    Parameters(MCPForecastRequest {
        latitude,
        longitude,
    }): Parameters<MCPForecastRequest>,
) -> Result<CallToolResult, ErrorData> {
    // ...
}
```